# How to build an activity log for a Claude Managed Agents session

This log lists the built-in tools an agent called, the messages it sent to other agents and the moments when context was summarized. It uses the Claude API's beta List Events endpoint.

**1. Filter by event type.** The `types[]` query parameter limits the response, and results are chronological by default.

```http
GET /v1/sessions/{session_id}/events?types[]=agent.tool_use&types[]=agent.tool_result&types[]=agent.thread_message_sent&types[]=agent.thread_context_compacted
```

**2. Walk the `data` array.** This Python function takes the parsed events:

```python
def log(events):
    tools = {}
    for e in events:
        if e["type"] == "agent.tool_use":
            tools[e["id"]] = e["name"]
            print(e["processed_at"], "call", e["name"], e["input"])
        elif e["type"] == "agent.tool_result":
            print(e["processed_at"], "result", tools.get(e["tool_use_id"]))
        elif e["type"] == "agent.thread_message_sent":
            target = e.get("to_agent_name") or "primary agent"
            print(e["processed_at"], "to", target, e["to_session_thread_id"])
        elif e["type"] == "agent.thread_context_compacted":
            print(e["processed_at"], "context compacted")
```

**3. Understand each branch.**

- `agent.tool_use` fires when the agent invokes a built-in agent tool. `id`, `name`, `input` and `processed_at` are always present; `evaluated_permission`, `evaluation` and `session_thread_id` are optional and can be added to the log with `.get()`.
- `agent.tool_result` is the result of that execution. It points back through `tool_use_id`, which equals the `id` of the corresponding `agent.tool_use` event.
- `agent.thread_message_sent` identifies the destination thread by its public `sthr_` ID in `to_session_thread_id`. The optional `to_agent_name` names a callable agent and is absent when the primary agent is the recipient.
- `agent.thread_context_compacted` reports that compaction, meaning summarization of context, took place. There is no summary text to print, since its only fields are `type`, `id` and `processed_at`.